**Why did Claude overwrite the wrong file in my S3 bucket?**

*Our export job names files like `reports//may.csv`. Claude, working in Slack through our AWS role connection, wrote to `reports/may.csv` instead. What happened?*

Agent Proxy changed the path. In Claude Tag's federated agent access, Agent Proxy handles the requests that a cloud connection covers, and it rewrites some paths along the way. In a request's path, both `reports//may.csv` and `reports/./may.csv` become `reports/may.csv`. The request can then read, overwrite, or delete `reports/may.csv` rather than the object Claude named. This applies to Amazon S3 and to Google Cloud Storage. Avoid repeated slashes in the names of objects that Claude works with, and change your export job so that its names don't contain them.